`event_deltas[]=agent.thinking` on a Claude Managed Agents stream request buys one thing: early notice that thinking has started. The stream emits a single `event_start` for the upcoming `agent.thinking` event and no `event_delta` events after it. When the buffered `agent.thinking` event concludes the preview, it contains no thinking content either. The option suits a progress indicator and offers no way to read the model's reasoning.